Farah, a solo developer supporting a small accounting practice, deployed the example gateway without changing which agents it accepts. Claude's requests from the bookkeeping channel are refused, and she doesn't know which agent was turned away.

This follows from the default behavior of the sample gateway for Claude Tag's federated agent access. It accepts only the subjects listed in its configuration, where a subject is the token value that identifies an agent. It also logs the verified subject of each agent it rejects.

Farah finds the rejected subject in the gateway's log and confirms that it starts with her **Subject prefix**, `wimse://identity.anthropic.com/org/<your organization ID>/agent/`. Then she adds it to the configuration, bearing in mind that a logged subject can belong to an agent that several channels share.